**`srt-proxy-agent.jar`**

`srt-proxy-agent.jar` is the Java proxy agent of Anthropic Sandbox Runtime (srt), which configures sandboxed JVMs to use srt's proxy. It ships in the npm package at `vendor/java-proxy-agent/srt-proxy-agent.jar`, and its source is in `vendor/java-proxy-agent-src/`. The release workflow builds it, and a local build needs JDK 17 or later:

```bash
npm run build:java-agent
```

If srt does not find the jar, it leaves `JAVA_TOOL_OPTIONS` alone and JVMs behave as before. Bundlers can point at their own copy with `javaAgentJarPath`.